**`create-mcp-app`: the fastest way to start an MCP App**

The `create-mcp-app` skill, also called the MCP Apps skill, lets an AI coding agent with Skills support scaffold a complete MCP App project. An MCP App is an interactive UI application for the Model Context Protocol (MCP), and a skill is a folder of instructions and resources that an agent loads when relevant. Using an agent with this skill is the fastest way to create an MCP App. The alternative is to set up the project manually.